**Adding subagents on the fly and toggling thinking with Tab**

Users who wanted to add subagents dynamically in Claude Code gained the `--agents` flag for that purpose, and those who wanted to switch thinking on or off could press Tab, a setting that carried over from one session to the next. Anyone relying on `claude config` lost it at the same time, since the command was unshipped. Developers building on the Claude Code SDK found it renamed the Claude Agent SDK. All four changes came in Claude Code 2.0.0.